**Q: We're a small team and our docs keep falling behind the product. I'm curious what kinds of jobs Promptless with Claude is actually pitched for. Any concrete situations?**

The Promptless listing on the Claude marketplace names three. The first is fixing outdated pages after a product change, which is close to the problem you describe. The second is drafting new content alongside the code it documents. The third is reorganizing documentation sections as your product grows. The listing calls the plugin "Perfect for" these cases, which is its own characterization. All three rest on the abilities it claims for Claude once Promptless is connected: searching across every page, reading and editing content directly, and shipping changes.